`max_edge` and `max_tokens` are the two limits that your rescaling code uses to work out the size to which Claude resized an image: the largest allowed side in pixels and the visual token budget. They must match the resolution tier of the Claude model that handled the request. Limits from the other tier yield wrong resized dimensions and shift every coordinate with no error. In Python:

```python
standard_tier = dict(max_edge=1568, max_tokens=1568)
high_resolution_tier = dict(max_edge=2576, max_tokens=4784)
```